**`managed-settings.json` for organization-only mods in Claude Code**

This managed settings file lets an organization's own mods run in Claude Code and blocks the ones users bring. A mod is a plugin that runs code inside Claude Code.

```json
{
  "extraKnownMarketplaces": {
    "acme-tools": {
      "source": { "source": "directory", "path": "/opt/acme/claude-plugins" }
    }
  },
  "enabledPlugins": { "acme-guard@acme-tools": true },
  "prependPlugins": ["acme-guard@acme-tools", "sec-default@builtin"],
  "pluginConfigs": {
    "cc-plugin-sec-default@builtin": {
      "options": { "allowManagedModsOnly": true }
    }
  },
  "disableSideloadFlags": true
}
```

The first three keys install `acme-guard` so that it counts as the organization's and run it first, followed by the built-in guard (`sec-default@builtin`, Claude Code's own policy mod). `allowManagedModsOnly` makes Claude Code refuse users' mods, so none of their hooks run. Users keep their settings hooks, status lines and `/goal`.